A lab's research software engineer is asked to regenerate a comparison table for new designs and needs to know what can run from sequences alone. The `binder-gauntlet` skill, in Anthropic's life-sciences GitHub repository, includes `scripts/sequence_profile.py`. According to the Binder Gauntlet back-tests page, that script reproduces every sequence column of the developability reference panel.

The structure columns need more: a solvent-accessibility library and a model of the complex. The engineer can therefore plan two stages. Sequence-based descriptors such as isoelectric point, GRAVY (mean Kyte–Doolittle hydropathy) and lysine count come from the script. Values such as the hydrophobic share of the unbound surface or the surface buried in the interface wait for a structure. For the reference values, accessibility was computed by Shrake–Rupley with a 1.4 Å probe and protein heavy atoms only.